**Metric specification: a dashboard for preserved-thinking health**

*Scope.* This dashboard covers traffic to Claude API models with preserved thinking, where replayed `thinking` blocks are valid only if the conversation before them is unchanged. Those models are Claude Haiku 5.5, Sonnet 5.5+, Opus 5.5+, Claude Mythos 5.1 and 5.2, and Claude Fable 5.1 and 5.2. Anthropic's Prefix checks page carries the list and recommends append-only conversations.

*Primary metric.* For each conversation, record two values: did it break, and at which turn. The headline figure is the number of conversations that keep their reasoning. This per-conversation view is what reveals whether a fix worked.

*Rejected metric: affected requests.* Suppose the harness edits an early turn once in a long session. Every thinking block after that edit becomes invalid, and the stale block fails again whenever a later request replays it. If fifteen more requests carry it, a request counter shows fifteen failures for one broken conversation. The counter overstates the damage, so it stays off the headline panel.

*Use in a migration.* `/claude-api preserved-thinking-migration` is built for a harness that already exists and follows a cycle of scanning, measuring, fixing and re-measuring. Its opening step fixes the scope, the quality bar and the baseline, and the team takes its baseline in per-conversation terms. Its closing step delivers the break profile and the changes, and the team compares them against that baseline using the same unit.